**`VerifyRoleArn` and its six sibling outputs**

`VerifyRoleArn` is a Terraform output in the Amazon S3 setup file for Enterprise Frontier Safeguards (EFS) on Claude Platform. Its description reads "The verifier role." Six more outputs return the ARNs of the other IAM roles: `IngestRoleArn`, `ReadRoleArn`, `MaintenanceRoleArn`, `MediaErasureRoleArn`, `TranscriptsRoleArn` and `ReviewRoleArn`.

```hcl
output "VerifyRoleArn" {
  description = "The verifier role."
  value       = aws_iam_role.anthropic["verify"].arn
}
```

Anthropic publishes a copy of this file for review only. The file a customer actually runs comes from the **Connect storage** dialog box.